`enabled = false`, when set in the first of the three applies that replace a Claude Tag channel in Terraform, carries over to the new channel. The second apply changes `slack` to the new channel's IDs while that value is still in the resource block, so Claude is off there. It stays off until the third apply sets the `enabled` value the new channel needs. The Claude Tag API is a beta for Claude Enterprise organizations only.